Sandbox per session means that a poller launches a fresh sandbox each time it claims a session. It is one of two choices for where self-hosted Claude Managed Agents (beta) sessions run, the other being in process. Pick it for stronger isolation, such as a fresh filesystem, resource limits, or network controls that apply per session. The `ant` CLI and the Python, TypeScript and Go SDK workers all support it, and Kubernetes users have a Helm chart.